Deployment of the sample project management app in Anthropic's archived AWS re:Invent 2025 coding agent demo is left to CI/CD: GitHub Actions performs an S3 sync and runs the AWS Cloud Development Kit (CDK) deploy command.

```bash
cdk deploy
```

As for build outputs, `cdk synth` yields the CloudFormation template, CDK takes care of bundling the Lambda handlers with esbuild, and `npm run build` inside `frontend/` creates `dist/`. These steps are set out in `prompts/canopy/BUILD_PLAN.md`, the build plan for Canopy.